**Bug hunt: three mistakes in one agent definition**

A developer wants a Claude Managed Agents (beta) agent on Claude Sonnet 5.6 that works alone and consults an advisor, a model that gives the primary thread strategic guidance mid-turn. This Python SDK draft is wrong in three ways:

```python
agent = client.beta.agents.create(
    name="Build fixer",
    model="claude-sonnet-5-6",
    system="Fix failing builds. Use send_to_agent to ask the advisor.",
    multiagent={
        "type": "multiagent_20261001",
        "advisor": {"type": "enabled", "model": "claude-opus-5-6", "max_uses": 3},
    },
)
```

**Mistake 1: `max_uses`.** It was carried over from work with `advisor_20260301`, the advisor server tool on the Messages API. The Managed Agents member consists of `type` and `model` only, and has no `max_uses`, `max_tokens` or `caching`. Client code ported from the same project needs attention as well, because advice arrives in thread events here and not in `advisor_tool_result` blocks.

**Mistake 2: the prompt.** `send_to_agent` cannot reach the advisor, and `list_agents` does not reveal it, because the advisor is not a roster agent. Only the primary thread consults it, so subagents added later would have no access to it.

**Mistake 3: delegation is still on.** Leaving out `subagents` and `workflows` keeps their default, which is on. An agent meant to do the work itself must disable both.

The corrected call:

```python
agent = client.beta.agents.create(
    name="Build fixer",
    model="claude-sonnet-5-6",
    system="Fix failing builds.",
    multiagent={
        "type": "multiagent_20261001",
        "advisor": {"type": "enabled", "model": "claude-opus-5-6"},
        "subagents": {"type": "disabled"},
        "workflows": {"type": "disabled"},
    },
)
```